**Getting more from a long session in Claude Code**

When a Claude Code session runs long, one of the most practical ways to get more out of it is to delegate tasks instead of doing all the work in the main conversation. The delegated work happens in isolation, and a focused summary comes back. The Claude Code feature behind this approach is subagents, assistants that each work in their own context window.